How was the data anonymized, and could individuals realistically be re-identified given this data set? Claude is told to put those two questions to anyone who describes data as anonymized during privacy triage, because the label alone does not automatically justify a PROCEED result, meaning clearance to go ahead. The instruction comes from the `use-case-triage` skill, which Anthropic publishes in the privacy-legal plugin of its claude-for-legal GitHub repository.